# Decision guide: choosing agent and session IAM actions on Claude Platform on AWS

On Claude Platform on AWS, the `/v1/agents` and `/v1/sessions` routes are governed by separate AWS IAM actions, each written with the prefix `aws-external-anthropic`. Start from the job a principal performs.

**Does it define or maintain agents?** New agents come from `POST /v1/agents`, under `CreateAgent`. Edits go to `POST /v1/agents/{id}`, under `UpdateAgent`.

**Does it retire agents?** Grant `ArchiveAgent`, which covers `POST /v1/agents/{id}/archive`. Archiving is the only option because agents cannot be hard deleted. For the same reason, a deny on `aws-external-anthropic:Delete*` leaves archiving possible. To keep a principal from all agent writes, deny `CreateAgent`, `UpdateAgent` and `ArchiveAgent` together.

**Does it only inspect agents?** `ListAgents` serves `GET /v1/agents`. `GetAgent` serves `GET /v1/agents/{id}` and `GET /v1/agents/{id}/versions`.

**Does it start and drive sessions?** `CreateSession` authorizes `POST /v1/sessions`, and writes such as sending events to the existing session need `UpdateSession`.

**Does it observe sessions?** `ListSessions` covers `GET /v1/sessions`. `GetSession` goes much deeper, reaching metadata, events, the event stream with its conversation history, resources, and threads with their own events and streams. A principal may already have it. The `Get*` wildcards in `AnthropicReadOnlyAccess`, `AnthropicInferenceAccess` and `AnthropicLimitedAccess` match it, and `AnthropicSelfHostedEnvironmentAccess` carries an explicit grant.

**Does it clean up sessions?** Unlike agents, sessions offer two choices: `ArchiveSession` for `POST /v1/sessions/{id}/archive` and `DeleteSession` for `DELETE /v1/sessions/{id}`.